An architect's assistant maintains a Windows review app in which she shows floor plans from her monitor and sometimes watches a contractor present his screen. The Windows Zoom Video SDK treats these two directions differently, as the video-sdk skill of the Zoom plugin in Anthropic's knowledge-work-plugins repository shows. Her own share is controlled by the `IZoomVideoSDKShareHelper` singleton, the single share object fetched from the SDK:

```cpp
IZoomVideoSDKShareHelper* shareHelper = sdk->getShareHelper();
shareHelper->startShareScreen(monitorId);
shareHelper->stopShare();
```

The contractor's share is not reached through those calls. She subscribes to it inside the delegate callback `onUserShareStatusChanged`, using the `IZoomVideoSDKShareAction*` that the callback receives:

```cpp
void onUserShareStatusChanged(IZoomVideoSDKShareHelper* helper,
                              IZoomVideoSDKUser* user,
                              IZoomVideoSDKShareAction* shareAction) override {
    shareAction->subscribeWithView(hwnd, aspect);
}
```

The delegate is her class that implements `IZoomVideoSDKDelegate` and receives the SDK's events.